A procurement specialist named Wen, whose company is on a Claude Enterprise plan, reopens a vendor-sorting task that ran on her laptop last month. She can read everything in it but can't continue the work. A teammate in another role has no such trouble.

The likely explanation is the **Cowork** setting. In the unified Claude experience on Enterprise plans, Claude Cowork tasks that ran on your own computer need that setting on at two levels: for your role and for your organization. When an admin turns **Cowork** off at either level, those tasks open read-only.

Her teammate's working access points to the role level. Wen should ask her admin whether **Cowork** is on for her role, and for the organization as well. Both have to be on for her to continue tasks that ran on her computer.